A claude.ai project named Contract review might be classified under both `cost_code` `CC-4410` and `team` `legal`. In Claude Enterprise's beta project tags feature, the categories `cost_code` and `team` are tag keys, shown as "tags" in claude.ai. The codes `CC-4410` and `legal` are values. Each key and value pair forms one project tag. The project may have multiple pairs, though it cannot hold two values for the same key.